**Q: I'm building a report on our Linear cycles. What data can I pull, and is it true that I normally don't need to create cycles myself?**

That's true: cycles are usually auto-created. When you do need one, the Linear GraphQL API offers `cycleCreate(input: {teamId, startsAt, endsAt, name})`, and `cycleUpdate(id, input)` renames a cycle or edits its dates.

For reading, `cycles(filter, first)` lists cycles and `cycle(id)` fetches one. The linear-api skill reference in Anthropic's claude-tag-plugins repository names these key fields: `id`, `number`, `name`, `startsAt`, `endsAt`, `completedAt`, `progress`, `scopeHistory`, `completedScopeHistory`, `issueCountHistory`, `issues` and `uncompletedIssuesUponClose`. The three history fields and `progress` sit directly on the cycle object, next to its dates and its issues.